**From practice profile to finished AI impact assessment**

Getting to a finished AI impact assessment starts with checking that the team's practice profile has a populated house style. Governance tier and use case characteristics then decide between a fast and a full risk track. Intake follows as a conversation, not a form. Each regime in the regulatory footprint gets a classification of tier, prohibited-practice exposure and applicable obligations, with primary sources cited. Drafting in house style, a diff against AI policy commitments and the final output complete the sequence. These seven steps define the `aia-generation` skill in the ai-governance-legal plugin of anthropics/claude-for-legal.